**Reference: the nine tools of the Zillow plugin for Claude**

The Zillow plugin listed in the Claude marketplace exposes nine tools. Grouped by what their names refer to, they fall into three sets.

*Zestimate tools (four).* A Zestimate is one of Zillow's estimates, and the listing describes access to "Zestimate home value estimates." Four of the nine tools carry the word in their names:

- `get_zestimate`
- `get_rent_zestimate`
- `get_zestimate_history`
- `get_zestimate_info`

*Affordability and mortgage tools (two).* The listing says that the plugin can calculate home affordability and monthly mortgage payments with live rates from Zillow Home Loans. Two tool names match those calculations:

- `calculateHomeAffordability`
- `interestRateMortgagePaymentSimulator`

*Search and lookup tools (three).* The remaining names refer to property search, to details of one property, and to information about a city or neighborhood:

- `zillow_property_search`
- `zillow_property_details_by_address_or_name`
- `zillow_city_neighborhood_real_estate_information`

The names follow more than one spelling convention. The two finance tools join their words with capital letters, as in `calculateHomeAffordability`. The four Zestimate tools begin with `get_` and separate words with underscores. The three search and lookup tools also use underscores and begin with `zillow_`.

Counting by group gives four, two and three, for a total of nine, and the Zestimate group is the largest of the three.